Writing a one-page help sheet for field inspectors, a trainer named Leandro needs to describe what happens after someone clicks to log in to Claude from Word and a browser tab opens.

The inspectors are using Claude for Microsoft 365, an Office add-in in early access in Claude for Government. After **Log in**, the pane shows a short code and the Claude for Government sign-in page opens in the default browser. There, each user:

1. Types their agency email address.
2. Signs in through the agency's identity provider.
3. Acknowledges the U.S. Government system-use notification.
4. Checks that the code on the page matches the code in the pane, then selects **Approve**.

Leandro's sheet should mention that the code lasts 10 minutes, after which the pane offers **Start over**.